The OECD AI Policy Observatory (`https://oecd.ai/en/`, HTML plus a newsletter) is named best for tracking non-EU, non-US AI rulemaking in the Regulatory Source Catalog for reg-feed-watcher, a skill in Anthropic's claude-for-legal regulatory-legal plugin. Two other entries share its International table. The Council of Europe (CoE) news page offers RSS and HTML and covers CoE treaties, including the AI Framework Convention. UK Parliament Bills has an RSS feed at `https://bills.parliament.uk/rss/publicbills.rss`, marked "verify". The catalog's URL check dates from May 2026.